A partnerships director at a bicycle parts distributor forwards a confidentiality agreement from a prospective supplier to the in-house lawyer and asks, "Can this be signed the usual way?" The lawyer wonders whether one of his tools fits the request.

It matches the intended use of triage-nda, a skill in the Legal plugin of Anthropic's knowledge-work-plugins repository. The skill's description names three occasions. The first is when a new non-disclosure agreement (NDA) arrives from sales or business development. The second is screening for embedded non-solicits, non-competes or missing carveouts, where carveouts are exceptions such as publicly available or independently developed information. The third is deciding whether an NDA can be signed under standard delegation.

The director's request touches the first and third. The lawyer runs `/triage-nda` on the document, and the skill classifies it as GREEN, YELLOW or RED.